# Code review: a team setup note for Claude Code voice dictation on macOS

A teammate proposed this note for colleagues whose terminal never appears in the macOS Microphone settings, which leaves them unable to grant access for `/voice`, the command that enables voice dictation in the Claude Code CLI:

```
# Fix microphone for /voice
tccutil reset Microphone
# close the terminal window, open a new one, run /voice
```

**Comment 1: the reset is too broad.** `tccutil reset Microphone` does run with no bundle ID (the identifier of an app), but in that form it removes microphone access from all apps on the Mac, Zoom and Slack included. Every one of them has to request access again the next time it's used, so this form should never be run during an active call. Name the terminal instead.

**Comment 2: list the identifiers.** The built-in Terminal is `com.apple.Terminal`, and iTerm2 is `com.googlecode.iterm2`. People on another terminal can find theirs with `osascript`.

**Comment 3: closing a window is the wrong instruction.** macOS won't re-prompt a process that is still running. The note has to say Cmd+Q, followed by reopening the app.

Revised note:

```
# Run the one line that matches your terminal
tccutil reset Microphone com.apple.Terminal
tccutil reset Microphone com.googlecode.iterm2

# Other terminals: look up the ID, then reset with it
osascript -e 'id of app "AppName"'
tccutil reset Microphone <bundle-id>

# Quit the terminal with Cmd+Q, reopen it, start Claude Code,
# run /voice, and allow microphone access
```